**Q: I assumed that once we use `managedMcpServers`, people can only run the MCP servers we give them. Correct?**

No. In Claude Code, `managedMcpServers` provides servers and locks nothing down. It delivers remote MCP servers to every user alongside the ones they have themselves, and it requires Claude Code v2.1.259 or later.

The restricting key is `allowManagedMcpServersOnly`. When it is `true`, Claude Code respects only the `allowedMcpServers` list that comes from managed settings:

```json
{
  "allowManagedMcpServersOnly": true
}
```

So pick by goal: `managedMcpServers` hands everyone a remote server, and `allowManagedMcpServersOnly` makes the managed allowlist the only one respected. Both keys are read only from a managed source, the settings your organization deploys, and do nothing in user or project settings files.